Late in a long job, a museum's archive-tagging tool showed three confusing things at once: one helper had halted over spending, another was still completing a request, and the session as a whole said it was waiting on the app rather than out of money. The developer suspected a race condition in his own code.

This is how Claude Managed Agents (beta) multiagent sessions behave. All threads, the separate event streams in which each agent runs, share one session budget. As that cap is reached, threads pause independently, each with `stop_reason: budget_reached`, so one can be paused while another finishes its in-flight request.

At the session level there is an order of precedence: a thread waiting on `requires_action` outranks the budget cap. His code should therefore not assume that every thread stops together, nor that the session-level status always shows the cap when a thread has hit it.